A request to the Claude API can fail because the connection breaks or because the API answers with an error, among other causes. In each case, the Anthropic Java SDK reports the failure with an unchecked exception, one that calling code need not declare. The thrown type is a subclass of `AnthropicException`, so catching that class handles both kinds of failure.

```java
try {
    client.messages().create(params);
} catch (AnthropicException e) {
    System.out.println("The request did not succeed");
}
```

Here `params` is a `MessageCreateParams`.